**Using the Linear plugin**

The Linear plugin for Claude Code is used by asking Claude, in natural language, to interact with the user's Linear workspace. Its listing in the Claude plugin marketplace suggests prompts to try, among them "create a Linear issue for this bug", "what are my assigned Linear issues?" and "search Linear for authentication issues". The first creates an issue, the second lists the user's assignments, and the third runs a search.